An `Origin` header on a request makes the Claude API treat it as a browser request. Browsers add the header, and server-side HTTP clients normally don't. Only requests that carry it must include `anthropic-dangerous-direct-browser-access: true`, and only they are subject to the block that some organization and workspace settings place on browser requests. A back end that forwards a browser's request as it is keeps the browser's `Origin` header in place, so the back end should create a new request to the Claude API instead.